Before his team adds a video-related extension to Claude, an operations lead at a small training company wants an exact inventory of what it can call. He keeps a spreadsheet with one row per tool and needs the names spelled correctly.

For the Motion plugin in the Claude marketplace, the spreadsheet needs eight rows:

- `get_chat`
- `get_chat_export`
- `get_motion_features`
- `get_session_status`
- `job_status`
- `list_chat_exports`
- `list_chat_messages`
- `list_chats`

Four of the names begin with `get_`, three begin with `list_`, and `job_status` has neither prefix. The set fits the plugin's stated purpose, which is browsing existing Motion chats, messages, job status and saved exports. He can also note in the spreadsheet that creating and editing videos happens only in the Motion app at https://motion.so.